**Any word on when Claude Enterprise gets FedRAMP?**

There is no date yet. Anthropic's Claude for government page says Claude Enterprise is not FedRAMP authorized today, but that Anthropic is pursuing FedRAMP Moderate authorization for it through the FedRAMP 20x program. Anthropic is listed as "in process" on the FedRAMP Marketplace and says it has no confirmed timeline to share yet. The level being sought is Moderate, not High. Until that authorization exists, Anthropic describes Claude Enterprise as appropriate for government uses that don't require FedRAMP, and Claude for Government is its FedRAMP High offering.